**Any downside to spinning up a lot of Claude Code subagents or sessions at the same time? It seems like free speed.**

It isn't free, because token usage multiplies when several sessions or subagents run at once. The warning covers both kinds of worker: full Claude Code sessions, such as the background sessions you dispatch from agent view, and subagents, the delegated workers that operate in their own context inside one session. Weigh it before starting something with a high worker count, for instance the `/batch` skill, which splits a large change into 5 to 30 subagents, or a dynamic workflow, whose script runs many subagents.